Before a weekend workshop on building meeting add-ons, an instructor needs to tell attendees what to install and which accounts to open, and several have asked whether they must pay for a tunnel service. The workshop follows the Hello World Zoom App quick start from the Zoom plugin, a partner-built Claude plugin in anthropics/knowledge-work-plugins, which lists three prerequisites. Attendees need Node.js 18+ for the Express server. They need an ngrok account, and the quick start says the free tier works; ngrok supplies the HTTPS tunnel to the local server that the redirect address uses. They also need an app in the Zoom Marketplace whose type is "Zoom App", since its Client ID and Secret go into the `.env` file. The instructor's email can therefore list those three items and say that a paid ngrok plan is unnecessary.